**How does `smb-onboard` decide which recipe to run once a connector is live?**

In Anthropic's Small Business plugin, the `smb-onboard` checklist keys its prove-value recipe, the first real run, to the connector's category, whichever connector fills it, in six rungs. First, any accounting ledger or payments/point-of-sale connector runs `cash-flow-snapshot`. Second, any CRM runs `lead-triage`, which ranks open leads and recommends today's callbacks with nothing written back. Third, a storefront or point-of-sale connector holding orders and stock runs `inventory-planner`, while a payments-only connector with no stock data belongs under rung 1. Fourth, any mail connector searches unread invoice-related emails and surfaces the top 3. Fifth, calendar runs `business-pulse`. Sixth, Desktop only walks through Desktop folder setup and creates the recommended structure.